**The planned sequence of Anthropic's November 12, 2026 webinar on Claude in Microsoft Foundry**

"Claude in Microsoft Foundry: control the cost, prove the value" is a technical session that Anthropic listed for November 12, 2026, in the hour from 10:00 to 11:00 AM PT. Its featured speakers came from both Anthropic and Microsoft. Anthropic's description set out a session in two stages.

The first stage was to concern the Claude API call itself. Each call involves choices that can lower its cost, and the webinar was planned to begin there. Anthropic's page names four ways of reducing the cost of any Claude workload in Foundry: picking the right model, setting effort, caching prompts, and trimming instructions.

The second stage was to show how Microsoft Foundry and Claude work together so that a customer's spend remains visible, predictable, and under that customer's control. Two items on the agenda dealt with controls. One asked how far an organization's existing Azure controls go in three areas, namely access, usage limits, and visibility. The other asked where the Claude apps Gateway, which adds controls for developer tools running on Foundry, fits alongside those Azure controls.